Tabs, bookmarks, and passwords in a user's own browser are never seen by Claude when it browses through a separate browser of its own, according to Anthropic. That separation describes the built-in browser in Claude Cowork, which opens inside the Claude desktop app and stands apart from the browser that the user runs for personal use.